**Too many try/catch blocks, and no signal that a stream is over**

Aisha develops a chat widget backend in Java. On version 0.2.0 of Anthropic's library, the compiler forces her to wrap client calls in try/catch, and she uses her own latch to learn when an asynchronous stream has ended.

Anthropic Java SDK 0.3.0, released on 2025-02-21, fits both complaints. It got rid of checked exceptions in the client; these are the exceptions Java requires code to catch or declare. It added the `AsyncStreamResponse#onCompleteFuture()` method, which can stand in for her home-made latch. It also supported `JsonField#asX()` for known values and updated the enum `asX` methods.

Aisha upgrades to 0.3.0, deletes the catch blocks that existed only to satisfy the compiler, and calls `onCompleteFuture()` on her `AsyncStreamResponse`. She reviews her enum `asX` calls as well, since they changed.